Members and invites, workspaces and API keys, rate limits and service accounts, workload identity federation and customer-managed encryption keys, compliance settings and organization info: these ten areas shared one milestone. On September 30, 2026, the client methods covering them came out of beta in the Python, TypeScript, C#, Go, Java, PHP, and Ruby SDKs and in the `ant` CLI. All of them belong to the Claude Admin API, reached through `client.organization` and `ant organization`.